**`sshHostProgramsPreinstalled` on Windows devices**

`sshHostProgramsPreinstalled`, the Claude Desktop key for SSH hosts with a preinstalled remote server and Claude Code, is written on Windows devices as a `REG_DWORD` of `1` in machine policy. One step comes before that: move any Claude Desktop keys that sit in user policy (`HKCU`) over to machine policy (`HKLM`). The reason is that once machine policy holds a value, Claude Desktop ignores user policy entirely.